**Q: Who needs to review a clinical trial protocol that Claude drafted? It cited sources and calculated power, so it looks finished to me.**

Citations and power figures don't replace expert review. A clinical trial protocol drafted by Claude is not medical, legal or regulatory advice, and it should get three kinds of review: clinical, regulatory and legal. Separately, a biostatistician should confirm the sample size, even if you already confirmed the sample size assumptions with Claude before it drafted.

You can make the reviewers' checking easier by asking Claude to link and quote the FDA guidance it used. Claude may miss relevant documents, so someone should also search the FDA's guidance directly.